**Commit message: add `ant` CLI setup to the shared dotfiles**

```
Add install and completion steps for ant (Claude API CLI)
```

This commit gives the dotfiles repository the commands for installing `ant`, Anthropic's command-line tool for the Claude API, and for enabling its shell completion.

**Default install.** macOS, Linux and WSL machines use the curl script. The same line doubles as the update step, because rerunning it updates a curl installation.

```bash
curl -fsSL https://platform.claude.com/install/ant.sh | sh
```

**Chosen version.** To get one particular release, pass its number after `sh -s`. Versions are listed on the GitHub releases page of anthropics/anthropic-cli.

```bash
curl -fsSL https://platform.claude.com/install/ant.sh | sh -s 2.24.0
```

**Source build.** This path is kept for contributors who have Go 1.26.11 or later, the minimum for building `ant`. The `export` line is needed only when `$(go env GOPATH)/bin`, where the binary lands, is not yet on `PATH`.

```bash
go install github.com/anthropics/anthropic-cli/v2/cmd/ant@latest
export PATH="$PATH:$(go env GOPATH)/bin"
```

**Completion for bash and fish.** Each shell's script is redirected into its own file.

```bash
ant @completion bash > /etc/bash_completion.d/ant
ant @completion fish > ~/.config/fish/completions/ant.fish
```

**Completion for PowerShell.** Reviewers should leave the quotes around `'@completion'` and the argument `pwsh` as they are. The dotfiles use the persistent form, which appends to the profile:

```powershell
ant '@completion' pwsh >> $PROFILE
```

Anyone who wants to try completion before touching the profile can load it directly:

```powershell
ant '@completion' pwsh | Out-String | Invoke-Expression
```